**We only use the lite report for our eval. Surely the attachment paths don't matter, since nothing gets displayed?**

They still matter. You're correct that the lite report in Claude API eval hill-climbing renders no artifacts: it just links each trace file. But the files are still used. Both you and the analyzer, which reads transcripts between rounds to propose changes, open them directly from the path in each attachment's `ref`. Keep every `ref` relative to the flow root, whether you build the full report or the lite one:

```json
"attachments": [{"kind":"pdf","ref":"baseline/inputs/case_3.pdf","alt":"source doc"}]
```